**Got a 400 starting with `'claude-opus-5-6' does not support tool types:`. Is my model ID wrong?**

The message is about your `tools` list. On the Claude API, that text means Claude Opus 5.6 rejected a tool type in the request, and the message names the rejected type. Any earlier version of the computer use tool causes it, including `computer_20251124` and `computer_20250124`.

Claude Opus 5.6 supports computer use through the `computer_toolset_20260801` toolset, so declare that in place of the old entry and drop the earlier version's beta header. This breaking change applies to code migrating from Claude Opus 5, Claude Opus 4.8, 4.7, 4.6, 4.5 or 4.1, and from Claude Sonnet 5.